Looking up an account, a contact or an opportunity, checking tasks, notes and meetings, or reviewing customer interactions can all be done from Claude by someone whose customer relationship management (CRM) data is in Salesflare. Adding a CRM record or changing one that already exists is possible there too, as far as the connected Salesflare user's permissions reach. These lookups and edits run through the Salesflare connector for Claude, listed in the Claude marketplace.